**Avoiding parallel tool calls: the two API idioms SEP-1577 weighed**

A flag whose unset value is false, so that parallel tool calls stay allowed unless someone opts out, is what the Model Context Protocol (MCP) proposal SEP-1577 (created 2025-09-30; Final, a historical record) favoured for sampling requests. The Anthropic API's setting fit that description: it sits inside `tool_choice` and is switched on with `disable_parallel_tool_use: true`. OpenAI's API reached the same goal differently, through a top-level param set as `parallel_tool_calls: false`. Despite the preference for Anthropic's idiom, `disable_parallel_tool_use` was subsequently taken out of the MCP `ToolChoice` type.